**Checklist: the first week of a new Claude Platform organization**

A fresh organization starts with a default workspace. Additional workspaces separate projects, environments or teams while billing and administration stay central. Work through these items in order.

- [ ] **Sketch the structure before creating anything.** Consider billing, access control and usage tracking needs, and let them decide the boundaries.
- [ ] **Accept the default workspace as it is.** It can't be renamed, archived or deleted, so the plan has to work around it.
- [ ] **Count what you'll need.** The default allowance is 1,000 workspaces per organization. Archived workspaces and the default workspace are excluded from the count, and the account team handles requests for more.
- [ ] **Split the environments.** A Development workspace with lower rate limits hosts testing and experimentation. Staging runs pre-production tests under production-like limits. Production carries live traffic with full rate limits and monitoring.
- [ ] **Carve out products that need their own numbers.** A project or product with a dedicated workspace has usage and costs that can be tracked separately.
- [ ] **Name for purpose.** "Dev - Internal Tools" and "Production - Customer Chatbot" each tell a reader what the workspace is for.
- [ ] **Set spend and rate limits.** They guard against unexpected costs and distribute resources fairly. A workspace limit can sit below the organization's limit but can't raise it, an unset one matches the organization's, and organization-wide limits always apply.
- [ ] **Schedule membership reviews.** Revisit who belongs to each workspace periodically so that only appropriate users retain access.